**The trust bundle used with `network.tlsTerminate` in srt**

`network.tlsTerminate`, the experimental TLS termination setting of Anthropic Sandbox Runtime (srt), points the sandboxed process at a trust bundle. The bundle contains the MITM CA, the certificate authority behind the certificates the proxy mints, together with the host's regular roots. That CA comes from `caCertPath`/`caKeyPath`, or is an ephemeral one if these are omitted. As a result, proxy-minted certificates and real upstream certificates both verify.